**Q: Allowed link URIs matching rules for HTTPS entries in a Claude directory connector: subdomains, ports, letter case?**

An HTTPS origin entry such as `https://docs.example.com` matches any `https://` URL whose hostname is exactly `docs.example.com`. The comparison is case-insensitive, and the port isn't compared. Subdomains never match implicitly, so `https://example.com` doesn't cover `docs.example.com`; list every subdomain you need as its own entry:

```text
https://example.com
https://docs.example.com
```

These entries go in the **Allowed link URIs** field of your Connectors Directory listing. A match lets your MCP App's `ui/open-link` request open without Claude's **Open external link** confirmation modal, on the condition that the request follows a real user gesture such as a button click.